Priya, a procurement analyst, spends her mornings copying prices from supplier websites and pasting them into Claude Desktop. Her company runs Claude Desktop on third-party (3P), and she wants Claude to work with the pages directly.

Claude Desktop on 3P gives Claude two routes to web pages, and both work in tasks and in Code sessions. Claude in Chrome is Anthropic's browser extension, which works in the user's own Google Chrome or Microsoft Edge with the tabs and sign-ins already there. The built-in browser is a **Browser** pane inside the app.

Her IT team's setup narrows the choice. Claude in Chrome is available only to organizations managed from the Enterprise Admin Console. If the configuration comes from MDM, a local file, or a bootstrap server, Priya uses the built-in browser, which is off by default until an admin turns it on.